# Trace: ten messages, two compaction attempts

Follow an agent on Claude Opus 5.6 (`claude-opus-5-6`) through the Claude API. It uses background compaction, a Messages API beta for select models that requires the `compact-2026-09-04` header. The agent requests a summary of its history and keeps working while the summary is written.

**First attempt.** The history holds messages 1 to 6. The agent records the count, sends a compaction request, and marks it pending. Messages 7 and 8 are appended meanwhile.

**First response.** Its `stop_reason` is something other than `"compaction"`, so it contains no compaction block. The rule is the one used by the regular compaction loop: leave the history untouched. Messages 1 to 8 all remain.

**Second attempt.** The failed request is no longer pending, which permits a new one. This request holds messages 1 to 8, and the agent records 8. Messages 9 and 10 arrive while it runs.

**Second response.** This time `stop_reason` is `"compaction"`. The agent removes the first eight messages and inserts the returned message. The history now reads: block, 9, 10.

**What happens to thinking in 9 and 10?** Because they came in during summarization, they count as kept turns. For an application that passes thinking blocks back to a model with preserved thinking, their thinking is not valid unconditionally. It lasts only while the conditions for kept thinking hold. The agent sends the swapped history on its first request after the block arrives, so that thinking produced during the wait stays valid.

At no point were two compaction requests open together, and no existing message was edited while one was running.